Planning a conference dinner, Wanjiru has six venue websites open. She flips from one to the next, noting capacity and menu options in a spreadsheet, and keeps losing track of which page she just read.

Claude in Chrome can manage multiple browser tabs simultaneously. The extension has a designated tab group, a set of tabs shown in a different color so it's clear which ones Claude is using. When Wanjiru drags the six venue tabs into that group, Claude can view and interact with all of the grouped tabs at once. She then asks in the side panel for a comparison of capacity and menus, and she no longer has to switch between tabs manually to compile the information. The extension runs in Google Chrome on paid Claude plans and isn't supported on other Chromium-based browsers or mobile devices.